# Five assumptions that fail when offering EFS on Amazon Bedrock

Enterprise Frontier Safeguards (EFS) keeps retained prompts and responses in storage under the customer's control. Platforms that serve Claude to their own end customers through Amazon Bedrock give each EFS end customer a Bedrock project, linked to a user profile that identifies the customer to Anthropic.

**"A successful response means EFS applied."** A request naming no project can be served outside EFS without any error. The profile is checked more visibly: omitting it, or sending a profile other than the linked one, returns a 400 error. Every EFS request needs both.

**"Existing routing can be reused."** EFS requests belong on the `bedrock-runtime` endpoint in the Region where the project lives. An application inference profile is not an option once a request names an end customer's project.

**"A project can be relinked."** A linked project is unable to move to another profile. Giving a customer a different profile means onboarding again with a new profile and a new project. Profiles shouldn't change, and where a change is needed, it must not happen more than once in any 30-day period.

**"Every customer gets one freshly created profile."** A customer who keeps an existing profile has it marked as eligible. A customer buying API access from the platform has the profile's access type set to `passthrough`. A customer who serves Claude to their own customers needs two profiles, since EFS applies only to their internal use.

**"A reviewer can label misuse freely."** Safety Cases are files reporting possible misuse. A response confirming misuse sets `determination` to `violation` and copies no more than four confirmed `policy_categories` from the Case, falling back on `other` if none fits.